For retention and conflicts purposes, a finished matter in Anthropic's claude-for-legal product-legal plugin stays readable after it ends, although it cannot be the active matter while closed. The plugin therefore archives instead of deleting: the folder moves from `matters/<slug>/` into `matters/_archived/<slug>/`, and the closing date is recorded in `history.md`. The subcommand of the `matter-workspace` skill that does this is `close`, as in this example:

```
/product-legal:matter-workspace close zenith-renewal
```